**Three conditions that disable schema-based output**

Three things together cause a Claude Messages API feature to be switched off: the organization is under EFS ZDR (the beta Enterprise Frontier Safeguards zero data retention arrangement), it uses a customer-managed key, and the request goes to a Claude Fable or Claude Mythos model. The feature that becomes unavailable in this combination is structured outputs on `/v1/messages`.